The server values file provides the connection string that a Kubernetes backup test of self-hosted Claude Managed Agents starts from. Look in `migrate.database.url`, and use `database.url` if that isn't set. The string names `<database>` and `<role>`. With those two values, a database administrator connects to the `postgres` database and creates the second database that will receive the backup:

```sql
CREATE DATABASE <database>_restored OWNER <role>;
```

Don't start a server on this database.